# Recipe: pin a parent context for a queued Agent SDK job

**Problem.** A worker takes jobs from a queue, and each job carries the W3C trace context of the request that created it. The Claude Agent SDK run should attach to that stored context, not to whichever span is active in the worker.

**Solution.** Pass the stored value as `TRACEPARENT` in the per-call environment. The SDK normally injects trace context from the active OpenTelemetry span, and it skips that step when `TRACEPARENT` is set explicitly. This Python function assumes that beta tracing (`CLAUDE_CODE_ENHANCED_TELEMETRY_BETA=1`) and the exporters are configured in the process environment:

```python
from claude_agent_sdk import query, ClaudeAgentOptions


async def run_job(prompt, stored_traceparent):
    options = ClaudeAgentOptions(env={"TRACEPARENT": stored_traceparent})
    async for message in query(prompt=prompt, options=options):
        print(message)
```

In TypeScript, set it in `options.env` after spreading `...process.env`.

**How far the trace reaches.** Two kinds of downstream work stay inside it:

- **Shell commands.** With trace-context propagation enabled, the Claude Code CLI forwards `TRACEPARENT` to all the Bash and PowerShell commands it runs. A command started by the Bash tool that emits its own spans has them nested below the `claude_code.tool.execution` span wrapping that command.
- **Subagents.** A subagent spawned through the Agent tool has its `llm_request` and `tool` spans placed beneath the `claude_code.tool.execution` span of that Agent call, so the whole delegation chain is one trace.

**Limits.** An inbound `TRACEPARENT` takes effect in Agent SDK and `claude -p` runs only, and an interactive CLI session ignores it. Span names are in beta and may change.